For a two-week pilot, a utility-billing vendor plans to switch a trial Claude setup on across its engineering Slack channels and off again afterward. One of those channels is where the on-call rotation works with Claude. Channel owners ask whether their settings will be disturbed.

The trial setup is a Claude Tag Bundle, which is attached to and detached from channels or workspaces through the Claude Tag API (beta, Claude Enterprise organizations only). Neither request changes the channel's or workspace's settings, so there's nothing to restore when the pilot ends.

The on-call channel may need to be skipped. Attach and detach both return `400` for a channel or workspace that an on-call setup manages. They also return `400` for the on-call Bundle itself. The pilot script should leave out both cases.